A consultant works from an aging laptop, and one of the servers she has attached to her coding assistant is slow to come up. She has two wishes: more control over how long that server gets to start, and no more waiting on it before she can type.

Claude Code 0.2.41 handled both. Claude Code is Anthropic's agentic coding tool that lives in the terminal, and users can add MCP servers to it. From that release, the MCP server startup timeout could be configured through the `MCP_TIMEOUT` environment variable, so the consultant could set that variable to adjust the limit. The same release also changed the launch sequence: MCP server startup no longer blocked the app from starting up.